A market research product sells competitor reports at a flat price. Its agent, built on `claude-opus-5-6`, searches, reads and decides what to look at next many times before replying to the customer. Some reports consume far more tokens than the price covers, and cutting them short leaves half-finished work.

This workflow is the kind that task budgets suit best: Claude makes multiple tool calls and decisions before finalizing output and awaiting the next human response. A task budget is an advisory token allowance for that whole loop, in beta on Claude Platform under the header `task-budgets-2026-03-13`.

Three needs point to it: having Claude self-regulate token spend on long-horizon tasks, having a predictable per-task cost or latency ceiling, and wanting Claude to summarize findings or report progress near the limit instead of stopping mid-action. The team adds `"task_budget": {"type": "tokens", "total": 64000}` to `output_config`.